**Q: When I save a conversation and restore it later, do I have to store thinking signatures and citations myself and send them back to the API? I also see a `claude.content` key I don't recognize.**

You don't manage any of that. Claude for Foundation Models, the beta Swift package for the OS 27 betas, keeps everything the API needs back on later turns on the transcript entries themselves. That covers thinking signatures, search results, citations, and a search that was still running when the model called one of your tools. The data lives under `claude.content`, a reserved metadata key, and the package replays it for you. Replay also works across a persisted `Transcript`. Treat the value of that key as opaque.